The lead developer at a veterinary-clinic software company has heard that agents can run on a server the company operates itself. She wants to try this for appointment-reminder agents and is looking for a sign-up button.

What she's after is self-hosted Claude Managed Agents, and access to it comes by request. The request goes to her company's Anthropic account team.

It's worth checking first whether a request is needed at all. If she already belongs to a Claude Console organization that has access, she can sign in to the Claude Console at https://platform.claude.com and switch to that organization. Reloading the self-hosted documentation page she was viewing is the last step. If none of her organizations has access, contacting the Anthropic account team is the way to ask for it.